Claude's Message Batches API takes care of retries when a request fails because Anthropic can't reach the customer-managed encryption key (CMEK), the key kept in your key management service (KMS). It keeps retrying until one of two things happens: the key becomes available, or the batch expires. On the Messages API, the same failure is a 503 error with the code `cmek_key_unreachable`, which you can retry yourself.